# Design note: who decides model-related settings in Claude Code

This note is for anyone who configures models in Claude Code across user (`~/.claude/settings.json`), project, local, and managed settings. Managed settings are the ones an organization deploys. Ordinary list keys are combined across files, but the model keys below should not be planned on that assumption.

**The starting model.** The `model` key follows the usual precedence among files, and two things outside the files can override it. Exporting `ANTHROPIC_MODEL` in the shell overrides `model` regardless of which file set it, and the `--model` flag overrides both the variable and the setting for a session. Overrides of this kind are decided per key. The way back to the settings value is to unset the variable or drop the flag, and whether the value can be recovered depends on the key.

**The fallback chain.** Order is meaningful in `fallbackModel`. Splitting a chain between a user file and a project file does not produce a longer chain: the highest-precedence file that defines the key supplies the full value. Write the complete chain in the file that is meant to win.

**The list of available models.** Once the applicable managed settings define `availableModels`, additions in user, project, or local settings have no effect. A developer in such an organization cannot extend the list from their own files. The arrangement can differ inside some apps that embed Claude Code, which are able to supply a model list of their own instead.

**Per-model entries.** Claude Code works through `modelSettings` one model at a time and resolves it alongside `effortLevel`. Evaluate the result for each model separately and consider both keys together.